Mei has spent months writing reusable instruction files for Claude Code. Her company now wants a custom agent in Python, and she expects to learn a second authoring format for it.

She can keep what she knows. Those files are Agent Skills, and the authoring guidance in the Claude Code skills guide applies to Claude Agent SDK sessions too. That includes the supported frontmatter fields, passing arguments with `$ARGUMENTS`, `$0`, and `$1`, injecting dynamic context with `` !`command` `` lines, and where skills load, including plugin namespacing and which skill runs when two share a name.

In the SDK, skills remain files such as `.claude/skills/<name>/SKILL.md`, and there is no programmatic API for registering them. If Mei sets `setting_sources` explicitly, she includes `"project"` for project skills and `"user"` for personal ones.